Issuer registration is a setup step for workload authorization grants (WAG) in Claude Managed Agents, a by-request beta on the Claude API. The issuer is the URL identifying your organization, returned when you create a `wag` credential. Register the full URL with the MCP server's authorization server, and give your agents access there. The place to do this depends on the MCP server, so look in its documentation or admin settings for how to accept workload authorization grants.